**Architecture decision record: models for a software documentation product**

*Context.* The product calls the Claude API for four jobs: tagging pages, answering reader questions, an agent that edits code samples across repositories, and long research reports.

*Decision.*

| Job | Model | ID | Reason |
| --- | --- | --- | --- |
| Code-editing agent | Claude Opus 5.6 | `claude-opus-5-6` | Recommended default for most work, including complex agentic coding |
| Research reports | Claude Fable 5.2 | `claude-fable-5-2` | Step up for the hardest long-running agentic and research tasks |
| Reader questions | Claude Sonnet 5.6 | `claude-sonnet-5-6` | Needs both speed and intelligence |
| Tagging | Claude Haiku 5.5 | `claude-haiku-5-5` | Fast, cost-effective task |

*Not chosen.* The previous models are Claude Opus 5.5 (`claude-opus-5-5`), Claude Sonnet 5.5 (`claude-sonnet-5-5`) and Claude Haiku 4.5 (`claude-haiku-4-5-20251001`, an ID that ends in a date).

*Consequences.* Claude Fable 5.2 is priced at 2x Claude Opus 5.6, so only the research job uses it. Of the seven models named here, Claude Opus 5.6 and Claude Fable 5.2 alone require 30-day data retention. Some organizations qualify to run those two with zero data retention (ZDR) instead. Anyone with a ZDR arrangement, or on a cloud platform, should check the model-specific data retention requirements first, because the Claude API returns a 400 error to a configuration that doesn't meet them.

*Verification.* A minimal Python SDK call is run once per ID, with only `model` changed:

```python
import anthropic

message = anthropic.Anthropic().messages.create(
    model="claude-opus-5-6",
    max_tokens=1024,
    messages=[{"role": "user", "content": "Hello, Claude"}],
)
print(message)
```

From a shell, the equivalent is `ant messages create --model claude-opus-5-6 --max-tokens 1024 --message '{"role": "user", "content": "Hello, Claude"}'`.